While reading logs from a cleanup script, Owen, a junior administrator at a publishing house, finds a response to a removal request that holds two IDs, and he is unsure what each one refers to. The response is the Claude API's `ServiceAccountRemoveResponse` object, and each ID is tagged, meaning that it starts with a prefix showing its kind.

The `service_account_id` field holds the tagged service account ID, which has the form `svac_...`. The `workspace_id` field holds the tagged workspace ID, which has the form `wrkspc_...`. Each is the ID that was named in the delete request:

```
DELETE /v1/organizations/workspaces/{workspace_id}/service_accounts/{service_account_id}
```

Owen can therefore match a logged response to the request that produced it by comparing the `svac_...` and `wrkspc_...` values with those in the request path.